**Only `v1beta1` shows up in `kubectl api-versions` now, so I take it GKE finished the sandbox migration for us?**

It didn't. If the cluster reached 1.37.2-gke.1325000 before you completed the move, each self-hosted Claude Managed Agents environment still needs work. An environment whose install still uses `v1alpha1` needs its sandbox chart reinstalled. The others need only step 6 of the move, which updates owner references so that deleted sandboxes don't leave volumes and Secrets behind. Run it in each environment's namespace:

```bash
for object in $(kubectl -n cma get pvc,secrets,pods,services -o jsonpath='{range .items[?(@.metadata.ownerReferences[0].apiVersion=="agents.x-k8s.io/v1alpha1")]}{.kind}/{.metadata.name} {end}'); do
  kubectl -n cma patch "$object" --type=json -p '[{"op":"replace","path":"/metadata/ownerReferences/0/apiVersion","value":"agents.x-k8s.io/v1beta1"}]'
done
```

Finish by checking the migration with a new session and an older one.